The SuperLawyer MCP server is the server behind Law&Company's SuperLawyer plugin for Claude. According to its Claude marketplace listing, it answers questions on Korean statutes and case law and cites its sources. The listing says the answers cover the provisions that apply and their interpretation, similar precedents from the Supreme Court and from lower courts, and counterarguments to opposing claims.